**Installing `mcp-server-dev` in Claude Code**

The `mcp-server-dev` plugin, which supplies agent skills for building Model Context Protocol (MCP) servers, installs in Claude Code with two commands run in order. The first adds the `anthropics/claude-plugins-official` marketplace, and the second installs the plugin.

```bash
/plugin marketplace add anthropics/claude-plugins-official
/plugin install mcp-server-dev
```